**Step by step: defining a coding agent that stays off the web**

Suppose you want a general coding helper on Claude Managed Agents, built with Anthropic's Go SDK. Work through it in this order.

Start with the agent, because a session can only reference an agent that already exists. `client.Beta.Agents.New` creates it as a reusable, versioned object from four fields of `anthropic.BetaAgentNewParams`: a plain-string `Name`, a `Model` struct whose `ID` names the model, a `System` prompt wrapped in `anthropic.String`, and a `Tools` slice.

Next, decide on web access. The agent toolset includes `web_fetch` and `web_search`. They should be enabled only if the job's description calls for the web, and "general coding helper" is open-ended, so both stay off. Each gets its own entry in `Configs`.

```go
agent, err := client.Beta.Agents.New(ctx, anthropic.BetaAgentNewParams{
    Name: "Coding Assistant",
    Model: anthropic.BetaManagedAgentsModelConfigParams{
        ID: "claude-opus-5-6",
    },
    System: anthropic.String("You are a helpful coding assistant."),
    Tools: []anthropic.BetaAgentNewParamsToolUnion{{
        OfAgentToolset20260401: &anthropic.BetaManagedAgentsAgentToolset20260401Params{
            Configs: []anthropic.BetaManagedAgentsAgentToolConfigParamsUnion{
                {OfWebFetch: &anthropic.BetaManagedAgentsWebFetchToolConfigParams{Enabled: anthropic.Bool(false)}},
                {OfWebSearch: &anthropic.BetaManagedAgentsWebSearchToolConfigParams{Enabled: anthropic.Bool(false)}},
            },
        },
    }},
})
if err != nil {
    panic(err)
}
```

Run this once, during setup, and store the agent's ID. The second and final step of the minimal flow is `client.Beta.Sessions.New(ctx, anthropic.BetaSessionNewParams{...})`, which starts a session referencing the stored agent. When you hand the agent over, explain that a job needing the web can have either tool switched on by setting `Enabled` to `anthropic.Bool(true)` in its entry.